**Q: What is `/claude-api build-eval` going to ask me to decide? I'd like to check with my product lead beforehand.**

Expect questions on these key decisions for an eval of a Claude-powered app:

- **Grader type:** how each output gets graded.
- **Where inputs come from:** the origin of the example cases.
- **What "good" means:** the standard an output is held to.
- **Which guardrails matter** for your app.

You won't face them as blank, open questions. The `claude-api` skill's workflow asks through the `AskUserQuestion` tool, with concrete options and Claude's pick listed first and labelled "(Recommended)". You can accept the defaults quickly or override one at the point you care about. In headless runs where that tool isn't available, the workflow asks one short question at a time.